The business objective is the yardstick when Pinterest Ads Optimizer - Automations.app audits how Pinterest Ads campaigns and ad groups have performed. Campaign audits are the first area named in this plugin's Claude marketplace description of its read-only skills. The skill that audits campaign and ad group performance in this way is called `pinterest-ads-campaign-audit`.